Claude via AWS AI Factories is meant to remove the barriers to running the most capable AI models in a customer's own data center. According to Anthropic, standing up the required AI infrastructure takes specialized expertise and years of effort, and it adds ongoing operational complexity. Under this offering, AWS builds and operates the dedicated deployment on the customer's premises.